**Q: Total beginner question, sorry! Claude just made me a slide deck that popped up next to our chat. It's a really rough draft. Can other people already see it?**

No. That deck is an artifact, the name for things Claude makes that you'd put in front of someone, such as a design, deck, document, dashboard, or small interactive tool. Artifacts start out private to you, the person who made them.

You can edit the deck, come back to it, and share it with others when it's ready. Artifacts are available on Free, Pro, Max, Ultra, Team, and Enterprise plans, and the Claude Help Center's information on sharing artifacts covers who can open them and what they see.